**A release bot that goes silent during deploys**

A platform team has built a release assistant on Claude Managed Agents. An engineer asks it to deploy a service and, while that runs, to draft the release note. The deploy takes several minutes, and during that time the assistant writes nothing and answers no one.

This is the default behavior: an ordinary tool call holds up the agent until the result arrives. The feature that fits is async tools, in beta on select models under the header `managed-agents-2026-04-01`. In a session with async tools, a short script written by the agent waits for the deploy's result, so the agent can work on the release note and reply to the engineer's messages while the call runs. The team enables it by setting `async_tools` to `{"type": "enabled"}` when creating the session.